`POST /v1/user_profiles` on the Claude API accepts four top-level fields for an end customer's user profile: `access_type`, `name`, `metadata`, and `external_user_details`. Inside `external_user_details`, you can send `entity_type`, `country`, `reference_id`, `onboarded_at`, `account_status`, `name_hash`, and `email_hash`. All of these are optional, with one exception. When the end customer buys API access from you, `access_type` needs to be set to `passthrough`.